A hobbyist publishes her recipe bot on GitHub as a public project. Soon the bot's Claude calls stop working, and an email from Anthropic arrives. Her first impulse is to switch the old credential back on.

What happened is Anthropic's partnership with GitHub at work, through GitHub's Secret scanning partner program. GitHub actively scans public repositories for exposed Claude API keys. On detecting one, it notifies Anthropic immediately, Anthropic automatically deactivates the key to prevent abuse, and the affected user receives a detailed email about the incident.

Reactivating is the wrong response, because that key has already been exposed in public. She should delete it, create a new Claude API key, and update the recipe bot and any other app that used the old one.